Pulling reports on Zoom Team Chat sessions or messages calls for scopes outside the `team_chat:` family. The Zoom plugin in Anthropic's knowledge-work-plugins repository keeps a reference of granular OAuth scopes that gives these endpoints only `:admin` scopes under the `report:` prefix. The chat message report scope names `chat_session` rather than messages.

| Endpoint | Scope |
|---|---|
| Get chat sessions reports | `report:read:list_chat_sessions:admin` |
| Get chat message reports | `report:read:chat_session:admin` |